The developers of a podcast transcript search tool run long GitHub Actions jobs that call the Claude API. A background shell loop keeps rewriting a token file on the runner, and they would prefer to drop both the loop and the file. Their jobs authenticate with Workload Identity Federation (WIF), which exchanges GitHub's identity token for a short-lived Anthropic access token.

The Anthropic SDK offers an alternative to the `ANTHROPIC_IDENTITY_TOKEN_FILE` path: pass it a token provider that calls `ACTIONS_ID_TOKEN_REQUEST_URL` directly. That URL is GitHub's token-request endpoint, exposed by the runner. It stays valid for the entire job, while each token it issues expires roughly 5 minutes after issuance.

The token provider option is not available in Java. If the team's job used the Java SDK, it would keep the file and rerun the fetch step periodically or in a background loop.